**`model_binding_mismatch`: keep sending everything**

`model_binding_mismatch` is a `reason` on `thinking_dropped` entries in `input_transformations`, the array the Claude API returns under the `thinking-binding-controls-2026-08-01` beta header. It means the model handling the request can't read thinking blocks from the model that produced them. Your code has no bug to fix, and you should keep sending the whole conversation. Its sibling, `organization_binding_mismatch`, means that another account produced the block and the API dropped it, which isn't yours to fix either.